**Q: An MCP server just terminated my event subscription. Should my client retry or give up?**

Branch on the error code. SEP-3415 (the MCP Events extension proposal, created 2026-10-05) requests five general-purpose error codes, and they also travel inside `terminated` signals, which a server uses to end a subscription. `NotFound` and `Unsupported` mean that the client should rediscover and resubscribe. `Forbidden` means stop. One point stayed unsettled: the SEP left as an open question whether these should be new code allocations or `InvalidParams` with typed `data`. The fact that clients branch on them was its argument for keeping them distinct.